**Monte Carlo in the Claude marketplace**

Monte Carlo appears in the Claude marketplace at claude.com/marketplace/plugins/monte-carlo, where its short description reads "Data & AI observability". The listing has an "Add to Claude" link for adding it to Claude.

The link between the two products is the Monte Carlo MCP server, which offers Claude a set of named tools. According to the listing, this server gives Claude direct access to the user's data & AI observability platform. Four activities are named: querying alerts, exploring lineage, creating monitors, and evaluating AI agent performance, all across the user's entire data stack.

The first two of those activities can be matched to tools by name. Alerts have four tools:

- `getAlerts`
- `updateAlert`
- `setAlertOwner`
- `createOrUpdateAlertComment`

Only one of the four begins with `get`. The other three begin with `update`, `set` and `createOrUpdate`, so the names in this group cover changing an alert, setting its owner and commenting on it as well as retrieving it.

Lineage has a smaller group of two. `getAssetLineage` is the tool named for the lineage of an asset, and `getDownstreamBiReports` is the one named for downstream BI (business intelligence) reports. Both names start with `get`.

These six alert and lineage tools make up a quarter of the 24 tools on Monte Carlo's marketplace listing.